A community theater's box office uses a Claude agent that checks seat availability and issues refunds. Its developer wrote a wrapper that intercepts every action and compares it against a hand-kept list of risky ones.

Claude Managed Agents handles this with permission policies. There are three policy types: `always_allow`, `always_ask` and `auto`, and `auto` can end in one of three outcomes. Policies are configured per tool, so the seat lookup can carry `always_allow` while the refund tool carries `always_ask`. The refund tool is one the developer defined herself, which makes it a custom tool, and policies cover custom tools too. When she reads the agent's events afterward, the two fields tied to permission policies are `evaluated_permission` and `evaluation`.